Automated sync, the feature by which a tool such as Argo CD manages a Kubernetes deployment, works against you while you upgrade self-hosted Claude Managed Agents. It can undo your changes, and it can restart the components that you stop. Turn it off before you stop the old release. Two conditions must hold before it goes back on: everything runs again, and the tool's source matches what you deployed.